When only a single element of a prototype needs to change, a comment can point Claude straight at it. With comments turned on, the user clicks that element and types the request; Claude carries out the edit and answers in the same thread. In Claude Design, this works as long as the "Send to Claude" box on the comment stays checked.